`get_final_message()` and `generate_tool_call_response()`: order of use

These two methods supply the halves of a history mirrored from the Claude API's streaming Python beta tool runner. For each yielded stream, take `stream.get_final_message()` and append it as the assistant turn. Check its `stop_reason` next. Only for a turn that continues, meaning `tool_use` or `pause_turn`, append `runner.generate_tool_call_response()`, the matching `tool_result` user turn, when it is not `None`.

```python
runner = client.beta.messages.tool_runner(..., stream=True)
for stream in runner:
    message = stream.get_final_message()
    history.append({"role": "assistant", "content": message.content})
    if message.stop_reason not in ("tool_use", "pause_turn"):
        break
    result = runner.generate_tool_call_response()
    if result is not None:
        history.append(result)
```